**Users can close our app and resume a chat days later; we reconstruct it from storage. Is that a risk area for Claude's thinking blocks?**

It is. Rebuilding a saved conversation is one of the causes of prefix check failures on models with preserved thinking, such as Claude Fable 5.2 and Claude Sonnet 5.5. The prefix check fails when `system`, `tools`, or an earlier message has changed since Claude produced a thinking block, or when a block between others is missing or moved. This cause has a fix of its own, separate from the fixes for rebuilt system prompts, changing tools, or summarized history. If resumed chats fail and you can't tell why, you can have an agent check your code to find the cause.